When should a client stop reading events from a Claude Managed Agents session? There are two exits: the session has terminated, or it has gone idle with a stop reason other than `requires_action`. An idle event with that stop reason leaves the loop running. Expressed in TypeScript, the conditions are `event.type === 'session.status_terminated'`, and `event.type === 'session.status_idle'` combined with `event.stop_reason.type !== 'requires_action'`.